Before trying to put a Claude Platform workspace under your own encryption key, check how the workspace handles data, since the key encrypts what is stored. If it keeps data for 30 days, the setting named **Standard data retention**, it qualifies. If it uses Enterprise Frontier Safeguards (EFS, in beta), it qualifies as well. No other workspace is eligible for a customer-managed encryption key (CMEK).